**`file-history/<session>/` in Claude Code**

`~/.claude/file-history/<session>/` stores snapshots of files taken before Claude changed them, and Claude Code uses these snapshots for checkpoint restore. On v2.1.359 or later, the directory also receives copies of some gitignored `.env` files from worktrees that were removed. Its contents are plaintext. Claude Code deletes them once they are older than `cleanupPeriodDays`, the retention setting with a default of 30 days.